Deciding what remains to be translated is mechanical in the Claude Code Migration Kit: any manifest entry still lacking an output file on disk is in the Step 3 queue. The entries follow the dependency map's order and were written earlier, in Step 1, when prompt 01's closing action used `scripts/make_manifest.py` to produce `migration/manifest.tsv`. The script for this queue of untranslated entries is `scripts/queue_runner.mjs`.